**Why can't a cache breakpoint sit between two members of Claude's computer use toolset?**

The members load together as one definition, so the Claude API doesn't accept `cache_control` inside a member's `configs` entry. The browser use toolset works the same way.

Place `"cache_control": {"type": "ephemeral"}` on the toolset entry itself. The breakpoint then lands after the toolset's definition, and the cached tool-definitions prefix runs from the first tool in `tools` through that point. This mirrors the rule for `mcp_toolset`, where the marker also belongs on the entry. Markers on a member's `tool_use` or `tool_result` blocks are a separate matter: within a batch action they are accepted and take effect at the end of the batch.